An engineer at a freight broker wrote a tool that pages through thousands of shipment records. Partway through, the request gets cancelled, and he wants the loop to stop instead of grinding on to the end.

In the MCP TypeScript SDK, a tool handler receives a second argument after the tool's inputs, named `extra` in the scaffold from the `build-mcp-server` skill of Anthropic's mcp-server-dev plugin. It carries `extra.signal`, an AbortSignal, which is the object that indicates the work has been cancelled:

```typescript
async ({ query, limit }, extra) => {
  // extra.signal is an AbortSignal — check it in long loops for cancellation
  const results = await upstreamApi.search(query, limit);
  return {
    content: [{ type: "text", text: JSON.stringify(results, null, 2) }],
  };
}
```

The scaffold's comment says to check this signal in long loops. For the shipment tool, that means adding `extra` to the handler's parameters and checking `extra.signal` while paging through records.